**My coworker sees a HIPAA compliance card in the Claude Console and I don't, though we open the same link. Why?**

Permissions or a dropdown could explain it. The **HIPAA compliance** card appears for organization admins who have the HIPAA management permission, on the Claude Console's Data privacy page at `platform.claude.com/data-controls/privacy`. If that address opens a different page, the card is on that page instead. When the page has a dropdown menu at the top and no card is showing, select **Organization** from the menu.

If your organization is eligible but you still can't open the page or find the option, ask an organization admin to complete the setup. The card starts self-serve enablement of HIPAA readiness, which is permanent: an administrator can't disable it afterward.